**Q: Medalist Rating lookups in Claude's Morningstar plugin only work if I have the Morningstar ID, right?**

No, the Morningstar ID is just one of three ways to identify the fund. The `medalist-rating-analyzer` skill in the Morningstar plugin for Claude is used when a user asks to rate, analyze or look up a specific fund by ticker, by name or by Morningstar ID. The skill analyzes that fund's Morningstar Medalist Rating, and the analysis includes pillar scores. It uses live Morningstar MCP data. The plugin works with Morningstar's proprietary data and research through the Morningstar MCP server.